**What decides whether a sandbox request gets out**

When Claude's work on a Slack channel task needs something beyond its isolated sandbox, such as a warehouse query, the request has to pass a checkpoint. There it is compared with admin-configured rules, which determine whether it continues and whether a credential is added. In Claude Tag this checkpoint is Agent Proxy. For Anthropic-hosted environments Anthropic operates it; a self-hosted Agent Proxy is a distinct deployment that an organization operates inside its own network.